# Reading Anthropic C# SDK Namespaces Segment by Segment

Each dotted segment in a namespace of Anthropic's official C# SDK narrows down what lives there, so walking the names from left to right is a quick way to learn the layout.

**`Anthropic`.** The shortest name holds the entry point. One line, `using Anthropic;`, brings in the client class `AnthropicClient` and the SDK's top-level options.

**`Anthropic.Models.Messages`.** Adding `Models.Messages` reaches the non-beta request and response types. `Model`, `Speed`, `ContentBlock`, `TextBlock`, `UserMessageParam` and `AssistantMessageParam` are all defined here.

**`Anthropic.Models.Messages.Batches`.** One segment further down are the Batch API types. They need a `using` line of their own that ends in `.Batches`.

**`Anthropic.Models.Files`.** Files take a sibling branch under `Models`. This namespace contains the Files API types, which go with `client.Files`.

**`Anthropic.Models.Beta`.** This branch begins with the shared beta constants, which sit directly in it.

**`Anthropic.Models.Beta.Messages`.** A level below the constants are the beta-endpoint equivalents of the message types. `BetaMessage` and `BetaRequestMcpServerUrlDefinition` are defined here, and so is a second `Speed` that mirrors the non-beta one.

Written as imports, the same walk looks like this:

```csharp
using Anthropic;                          // AnthropicClient, top-level options
using Anthropic.Models.Messages;          // Model, ContentBlock, TextBlock
using Anthropic.Models.Messages.Batches;  // Batch API types
using Anthropic.Models.Files;             // types for client.Files
using Anthropic.Models.Beta;              // shared beta constants
```

The two four-segment names are easy to mix up. `Anthropic.Models.Messages.Batches` is for the Batch API, while `Anthropic.Models.Beta.Messages` is for requests and responses on the beta endpoint, and only the second one contains `BetaMessage`.